A podcast host is offered $2,500 a year to recommend an SEC-registered advisory firm on air, and the firm's operations manager asks what paperwork and wording the deal needs. The SEC compliance checklist in Anthropic's Claude for Financial Advisors plugin, as of July 2026, covers testimonials and endorsements and calls the person giving one a promoter. It requires clear and prominent disclosure of three things: whether the promoter is a client or investor, whether cash or non-cash compensation is provided, and material conflicts of interest. A written agreement is required with promoters compensated above the de minimis amount, the small-payment threshold of $1,000 per 12 months. The host's fee exceeds it. The promoter also must not be a "bad actor" under the disqualification provisions.